Only the gateway's own credential is sent when self-hosted Claude Managed Agents calls a model gateway through a route such as `"https://llm-gateway.example.com/v1/projects/my-project/locations/global/publishers/anthropic/models/{model}:rawPredict"`. The request style comes from Claude Models on Google Cloud (Google managed), yet the server obtains no credential from Google. Keep `inference.credentials` as you would for another gateway format, and map models with quoted, colon-free values like `claude-opus-5-6: "claude-opus-5-6"`. With `inference.provider` at `gateway`, this setup is selected by `format: vertex-raw-predict`.